**When to start a custom tool in an async tools session**

A custom tool is run by the client's own code, so the client must decide when to begin. For Claude Managed Agents sessions created with async tools enabled, a permitted call begins the moment its event is read from the stream, and a refused call is never executed. The decision rests on the `agent.custom_tool_use` event: start immediately if its `evaluated_permission` is `allow`, and leave the tool unrun if it is `deny`.